**Q: I came across a file called prompts/canopy/BUILD_PLAN.md in an Anthropic GitHub repo. What is it?**

That file is the project specification for Canopy, a JIRA-like project management application. It lives in anthropics/riv2025-long-horizon-coding-agent-demo, the repository Anthropic built for its AWS re:Invent 2025 demo of an autonomous agent that builds full-stack applications from GitHub issues. The plan describes Canopy's core functionality, such as sprints, boards, backlog, epics, search and time tracking, and its aesthetic guidelines, down to colors, fonts, spacing and button styles. Note that the repository is archived and no longer maintained: the code is provided as-is for reference, with no further updates, bug fixes or security patches.